Compaction blocks, summaries, messages, `system` and `tools` are all places to clean when a Claude conversation holds a secret or personal data that must be deleted. Safety and privacy come before preserving Claude's thinking. Remove the text from every message and summary containing it and from `system` and `tools`. A compaction block holding it is deleted, and the conversation starts again from the developer's own summary. Thinking blocks after the text's first appearance go too. A harness that routinely redacts sent turns should redact before the first send.